To track how much committed Priority Tier capacity is left on the Claude API, send a Messages API request with `service_tier="auto"` to a model covered by an existing commitment (a legacy offering no longer sold) and read the response headers. For input, the limit, remainder and reset time arrive in `anthropic-priority-input-tokens-limit`, `anthropic-priority-input-tokens-remaining` and `anthropic-priority-input-tokens-reset`. For output, the matching headers are `anthropic-priority-output-tokens-limit`, `anthropic-priority-output-tokens-remaining` and `anthropic-priority-output-tokens-reset`. A reset value is a timestamp, such as `2025-01-12T23:11:59Z`.